Beatriz manages a core facility with five kinds of instruments. She is training new staff to recognize which exported numbers were derived and which were read directly.

The instrument-data-to-allotrope skill, from the bio-research plugin in Anthropic's anthropics/knowledge-work-plugins repository, separates raw from calculated values in its Allotrope Simple Model (ASM) output. It lists these common calculated fields:

| Instrument | Calculated fields |
|---|---|
| Cell counter | Viability %, cell density dilution-adjusted values |
| Spectrophotometer | Concentration (from absorbance), 260/280 ratio |
| Plate reader | Concentrations from standard curve, %CV |
| Electrophoresis | DIN/RIN, region concentrations, average sizes |
| qPCR | Relative quantities, fold change |

DIN is the DNA integrity number. These fields are derived values, so they go in `calculated-data-aggregate-document`, while direct readings go in `measurement-document`. A fold change from a qPCR run, for instance, is calculated. Beatriz can find more detailed guidance in `references/field_classification_guide.md`.